**Checking whether one session reports to the company's collector**

A mobile developer named Sun-hee worked all afternoon in Claude Code, and her team lead sees none of it in the OpenTelemetry collector that the Enterprise Admin Console names. Before anyone digs through collector logs, she can check the session herself by running this in Claude Code and reading the **Telemetry** row:

```
/status
```

Some sessions never send to the organization's collector. A `claude ssh` session sends nothing, on any computer. On a computer with no managed settings, a session also sends nothing if it uses a claude.ai login, an Anthropic API key, or a base URL of the developer's own. Sun-hee's laptop has no managed settings and she was using her claude.ai login, which explains the gap.

When the row shows `configured to send to`, a collector that requires a token can still refuse the data.